**Q: Can HireOtto Marketing Skills make tracking changes in Google Tag Manager, or only look at my setup? And where do the changes go?**

It can make them. The `gtm-tracking-implementation` skill in the HireOtto Marketing Skills plugin for Claude both plans and implements tracking changes that have been requested. The work takes place in an explicit, unpublished Google Tag Manager (GTM) workspace. HireOtto names four things that the skill uses: native entity tools, the existing configuration, dependency-aware validation, and read-back. The plugin's connector for this platform is Hireotto Tag Manager, which connects to tagmanager.hireotto.com.